Priya leads a small data team that lives in Slack. Several times a day someone asks how a script behaves, someone else keeps a browser tab open to see whether a teammate's change has passed its checks, and minor cleanup jobs pile up untouched. She wants help with all three without leaving the channel.

Claude Tag, which the team addresses as `@Claude` in Slack, covers these jobs for GitHub repositories. It reads the code to answer questions in the thread, watches pull requests that a user names, and hands back changes as draft pull requests.

One condition applies. Claude Tag works only with the repositories an admin granted for that Slack channel. Priya's first step is therefore to have an admin grant her team's repository to their channel. After that, engineers and non-engineers alike can post questions that the repository can answer.